An IT administrator wants a way to tell which outgoing mail was sent by Claude on an employee's behalf. Some email handled through Claude's Microsoft 365 connector carries a message header identifying it as agent-initiated, and what gets tagged depends on the account type. With a work or school account, emails that Claude sends include the header. Teams messages, file writes, and calendar writes aren't tagged, so the header won't reveal those actions. The rules differ for a personal Microsoft account: emails that Claude sends, forwards, or drafts include the header, while drafts Claude didn't create and calendar invitations aren't tagged. For her organization's work accounts, then, she can look for the header on sent email but not on chat messages, changed files, or calendar changes.